Playtesters for a board-game publisher report rule problems in chat, and an agent turns the reports into Linear issues over MCP. All the developer holds is one key string beginning with `lin_api_`.

A fixed key like this maps to the `static_bearer` credential in Claude Managed Agents vaults (beta, header `managed-agents-2026-04-01`). A vault is one end user's collection of credentials, and `static_bearer` suits MCP servers that accept an API key, a personal access token or something similar. No refresh flow is involved, so `auth` in this Python call has three fields:

```python
bearer_credential = client.beta.vaults.credentials.create(
    vault_id=vault.id,
    display_name="Linear API key",
    auth={
        "type": "static_bearer",
        "mcp_server_url": "https://mcp.linear.app/mcp",
        "token": "lin_api_your_linear_key",
    },
)
```

Here `vault` is a vault created earlier. Once a session references it, the token is injected whenever the agent connects to that server URL. The `token` field is write-only and never comes back in API responses.